# Sorting exercise: fixed term, policy, no default, or gone?

Six retention horizons decide what a Claude Compliance API integration can retrieve later. Place each item below in one of four bins, then check the answers.

**Items**

A. A record in the Activity Feed
B. A project and its files
C. A transcript of a session on a user's machine
D. A transcript of a cloud session that is not Claude Tag
E. A Claude Tag session transcript
F. A file hard-deleted through a Compliance API `DELETE` endpoint

**Bin 1: a fixed term.** A belongs here, at 6 years under Anthropic's control. C does too, by default: local session transcripts last 6 years, or 30 days in organizations with HIPAA readiness enabled. When the organization sets a finite custom conversation retention period, that period governs C in place of the 6-year default.

**Bin 2: the organization's policy.** B goes here. Chat, file and project content follows the organization's claude.ai retention policy, unless a user deletes it sooner.

**Bin 3: no default period.** D and E share this bin but have different owners. Remote session transcripts like D are controlled by users by default, and the organization's retention policy also applies to sessions that Claude starts from a chat. Claude Tag transcripts like E are controlled by the organization and are deleted with their channel or Slack workspace.

**Bin 4: gone.** F is not retained. The caller of the endpoint controls the deletion, which is permanent and has no recovery window.

**Follow-up question.** What should have happened to F first? A workflow that might hard-delete, such as one enforcing data loss prevention rules, retrieves and archives the target content before making the call.